Grace built an alert that posts "settings changed" whenever a Claude Tag workspace's timestamp advances. Her team keeps opening alerts and finding every setting the same as before.

The alert over-reads `updated_at`. On workspaces returned by the Claude API's beta List Slack Workspaces endpoint, `GET /v1/organizations/claude_tag/slack_workspaces`, this field is the time Claude Tag's record of the workspace last changed. Every change to a setting moves it, but it can also move when something changes that no response holds. A later value is a cue to read the workspace again and is no proof of an edited setting. Grace can compare the fresh `settings` with her saved copy before alerting. The timestamp also has a blind spot: attaching or detaching a Bundle does not by itself move `updated_at`.